A junior advisor had coffee this morning with someone who might move their retirement savings to his firm. He has a name and no documents in hand, and he assumes he has to wait before starting anything.

He can begin now with the prospect-intake skill in Anthropic's Claude for Financial Advisors plugin. The skill's required input is the prospect's name. Their files are needed too, but a request that arrives with nothing attached is described as a normal starting point and not a reason to hold off. The skill begins at Step 1, "Find the Files", where Claude is told to ask a single question up front: "do you want me to look for [prospect]'s files in your connected tools, or would you rather upload them here?" Claude gets the name either way, because both paths need it.